**Uploads and downloads when the browser runs on another filesystem**

Nothing in the Claude SDK notices that a browser is in another container or on a hosted service, so the precautions are yours to take. Have that browser reject downloads, except when its own host carries the confined download setup. Leave the `file_upload` member disabled too, except when the driver verifies upload paths on the browser's side. In the browser toolset (beta) for Python and TypeScript, a driver does this by supplying its own `BetaFilePolicy`, the policy that examines upload paths and document IDs and decides whether a download's path is shown to Claude.